**Q: We're getting low-numbered `AUTHRET_*` results from the Zoom Meeting SDK on Windows. How do I tell a credentials problem from an account problem?**

Codes 1 and 2 concern credentials, and codes 3 and 4 concern the account. The error table in the partner-built Zoom plugin for Claude, written for SDK v6.7.2.26830, lists them as follows:

- `AUTHRET_SUCCESS` (0) means that authentication succeeded.
- `AUTHRET_KEYORSECRETEMPTY` (1) means that the SDK key or secret is empty. Verify that the JWT token string is not empty.
- `AUTHRET_KEYORSECRETWRONG` (2) means that the key or secret is incorrect. Check that the app credentials match.
- `AUTHRET_ACCOUNTNOTSUPPORT` (3) means that the account does not support the SDK. Verify that it has SDK access.
- `AUTHRET_ACCOUNTNOTENABLESDK` (4) means that the SDK is not enabled for the account. Enable it.